The "Standing consent" passage of the Workflow tool's description is where an orchestration mode gets its permission in Anthropic's Python example for the Claude API. The Workflow tool runs subtasks as parallel agents, and the mode is the session switch that makes this the default. The passage tells the model to author and run a workflow for every substantive task, without asking first, for as long as the mode is on.

```python
"Standing consent: while a system message confirms orchestration mode is on, that "
"opt-in is standing. Author and run a workflow for every substantive task by default, "
"and lean toward verifying findings adversarially. Work solo only on conversational "
"turns or trivial mechanical edits. When a system message says the mode is off, "
"revert to the opt-in rule above."
```